**Q: I heard the Claude SDK translates my settings so they suit whichever fallback model takes over after a refusal. True?**

**A:** Almost entirely false. The client-side refusal fallback middleware (beta) doesn't adjust settings for the fallback model. If your request carries an effort level or a `speed` that the fallback model doesn't support, the retry returns that model's 400 error. Set suitable values on the entry for that model in your fallback list.

One setting is translated. A request with `thinking: {"type": "between_tools"}` is retried with thinking sent as `disabled`, unless the entry's own `thinking` applies. On streaming requests, the TypeScript, C#, Java and Ruby SDKs apply only an entry's `model` and `speed`, while Python, Go and PHP apply all entry fields.